design-space-explore, the Claude for Manufacturing skill that generates CAD variants in Autodesk Fusion, records a set of properties for every variant it makes. These are the parameter values, mass, volume, bounding box and every other property the model computed. The skill then produces a manifest, the document describing the batch, in the shape that the plugin's `trade-study-report` skill consumes.